Staff at a manufacturer retype purchase orders into supplier portals by hand. A developer wants Claude to fill in those web forms, and the company deploys Claude on Microsoft Foundry (hosted on Azure).

Since the work stays inside webpages and means acting on them, the browser use tool is the match. It gives Claude member tools such as `navigate`, `read_page` and `left_click`, which the application carries out in its own browser. On Microsoft Foundry (hosted on Azure), seven models offer it through the Messages API:

- Claude Opus 5.5, Claude Opus 5 and Claude Opus 4.8
- Claude Sonnet 5.6, Claude Sonnet 5.5 and Claude Sonnet 5
- Claude Haiku 5.5

With one of those as the model, the request needs one entry in `tools` and no `name` on it:

```json
{"type": "browser_toolset_20260801"}
```